After saving three sign-in addresses in the Microsoft portal, a systems administrator refreshes the page and counts only two where he put them. The third has moved to another heading, and he wonders whether to start over.

He is registering the Entra app for the Microsoft 365 connector for Claude Desktop in Claude for Government, and nothing is broken. Entra may show `msauth.com.anthropic.claudefordesktop://auth` under a separate **iOS/macOS** section after saving. That is expected, since it and **Mobile and desktop applications** are both public-client platforms.

To confirm, he opens **Manage > Manifest** and checks that this URI, `http://localhost` and `ms-appx-web://Microsoft.AAD.BrokerPlugin/APPLICATION_CLIENT_ID` (with the real client ID) appear under `publicClient.redirectUris` rather than `web.redirectUris`. If the list also contains `msauth.com.anthropic.claudefordesktop.helper://auth`, he removes that entry, because Claude Desktop does not use it.